**Q: I need to register my company's trade, and may have to change or cancel that registration later. How much of this can Claude do with Legistry?**

The Legistry connector covers all three trade filings. Claude can fill out a trade registration (Gewerbeanmeldung), a re-registration (Gewerbeummeldung) and a deregistration (Gewerbeabmeldung), and send them for signature. The related tools are:

- `create_gewerbeanmeldung`
- `create_gewerbeummeldung`
- `create_gewerbeabmeldung`
- `create_gewerbeanmeldung_unterzeichnung_link`

The last name refers to a signing link (Unterzeichnung means signing) for the registration. Sending a signature link counts as a change, so Claude asks your permission before doing it.